**The Claude keep-tail compaction sample sets `COMPACT_AT_TOKENS = 2000`. Should production code copy that number and its trigger logic?**

Don't copy the number. It is low so that a short demo conversation compacts; set yours near your real input budget. The trigger in this Python example for keep-tail compaction (Claude API beta, header `compact-2026-09-04`, which keeps recent turns verbatim after a summary) reads:

```python
conversation_tokens = response.usage.input_tokens + response.usage.output_tokens
if conversation_tokens > COMPACT_AT_TOKENS and KEEP_TURNS < turn < len(QUESTIONS):
```

`response` is the latest reply, `turn` is the current turn number and `QUESTIONS` is the sample's list of prompts. Output tokens count because the next request sends that reply too. The `KEEP_TURNS < turn` test requires more turns than the program keeps, so the older part submitted for summarizing is never empty.